**If we use Claude through Ramp Router, can Anthropic be the one that bills us for it?**

It can, through linked billing, which Ramp Router supports in beta. The condition is that Anthropic bills your Claude Platform organization directly. If it does, you can link that organization in Ramp Router, and Anthropic then bills you for the Claude usage that happens there. Ramp Router is the AI router powered by Claude, listed in the Claude Marketplace, that gives businesses one endpoint for leading AI models. Anthropic's bill under this arrangement covers the Claude usage, while any subscription that Ramp Router charges is billed separately.